A language-tutoring app on Claude Haiku 5.5 is being checked for edits to chat history. Its developer ran the migration script `prefix_diff.py` over a short captured lesson, saw clean results, and is about to declare the work finished.

One more line needs reading first: `replayed thinking blocks in the later request: N`. Preserved thinking, which Haiku 5.5 has, verifies each replayed `thinking` block against the conversation that produced it. If N is 0, the later request held no block to verify, so that pair is no evidence either way.

A zero is common for the first pair of any conversation, and also for apps that strip thinking before resending. The developer should draw conclusions from pairs where N is above 0, and should make sure the captures contain the assistant turns with `thinking` blocks and `signature` values exactly as returned.